# Before and after: a coding assistant moves to Claude Opus 4.7

Consider a Python coding assistant on the Messages API that shows the model's reasoning to its users. The table lists edits to expect from `/claude-api migrate`, the model-migration subcommand of the `claude-api` Agent Skill, when the target is Claude Opus 4.7.

| Before | After |
| --- | --- |
| `temperature`, `top_p`, `top_k` set | All three removed, a breaking change for Claude Opus 4.8 and Claude Opus 4.7 |
| `thinking: {type: "enabled", budget_tokens: N}` | `thinking: {type: "adaptive"}` |
| Assistant-message prefill | Structured outputs, where applicable |
| Reasoning shown to users | `thinking.display: "summarized"` added |
| `client.beta.messages.create()` | `client.messages.create()`, as part of beta header cleanup |

The `thinking.display` row addresses a silent default. On Claude Opus 4.8 and Claude Opus 4.7, the skill opts the code back into thinking summarization when reasoning is surfaced to users, as it is in this app.

The last row accompanies the removal of beta headers that the target model doesn't require. Examples of such headers are `effort-2025-11-24`, `fine-grained-tool-streaming-2025-05-14` and `interleaved-thinking-2025-05-14`.

Two further results are advice. The skill recommends a starting value for `output_config.effort`, which is `xhigh` for coding and agentic use cases on Claude Opus 4.7 and Claude Opus 4.8 (on Claude Opus 5 its example is the default, `high`). It also flags prompts that might behave differently on the new model: those for length control, tool triggering, subagents and instruction following.

Each change comes with an explanation of what was altered and why. The run ends with a checklist for the developer, typically integration tests, length-controlling prompts, and new cost and rate limit baselines.